**Q: Claude Sonnet 5, really hard agentic coding. Which effort level? I assume just max?**

Use `xhigh`. Extra high effort is the recommended setting on Claude Sonnet 5 for the hardest coding and agentic use cases.

The effort parameter trades intelligence against token spend, and Claude Sonnet 5 supports five levels: `max`, `xhigh`, `high`, `medium` and `low`. The default is `high`. The top level, `max`, gives absolute maximum capability with no constraints on token spending, so it fits when you want all available capability regardless of tokens used.

At `high`, `xhigh` or `max`, leave headroom in `max_tokens`, the hard limit on total output, so that Claude Sonnet 5 has room for thinking and tool calls.